**Terraform for Claude Tag: when it fits**

Terraform support for Claude Tag manages Claude's Slack channel and workspace settings through Anthropic's Terraform provider. It fits two situations: you keep your other configuration in Terraform, or you want to review a plan before Claude's settings change in Slack. It is not the recommended route if you run your own pipeline. In that case, sync settings from version control with the Claude Tag API. That API is in beta and serves Claude Enterprise organizations only.